A single concept can supply many kinds of answer in a test of an MCP server. Questions about a message might ask for its ID, its string, its timestamp, or just the month, day or year. Questions about a channel might target its ID, name or topic, and those about a user might want an ID, user name, display name, first or last name, email address or phone number. Mixing these forms, while keeping every answer one verifiable value, is the diversity rule in the MCP Server Evaluation Guide of Anthropic's mcp-builder skill (anthropics/skills repository).